**Can the consulted model run a tool or show its reasoning to the executor?**

No on both counts. When a lower-cost Claude executor model asks a higher-intelligence model for guidance, the model being asked works without tools, and context management does not apply to it either. Anthropic provides the system prompt it runs under. After it finishes, the executor is given only the written advice, with none of the thinking behind it. These conditions describe the advisor model in Claude Platform's advisor tool (beta).